# Which Claude for Government setting covers it? Four cases

**An analyst opens a spreadsheet and sees "Claude is unavailable for this document".** This message appears on a file blocked by **File access rules (Microsoft 365)**, a setting for Claude for Microsoft 365, the Excel, Word, and PowerPoint add-in. Rules key on Microsoft Purview sensitivity labels and either **Block** matching files or **Allow only matching files**. They can block Claude on a file or block attaching it. A file whose label the add-in cannot read counts as blocked for every feature that has a rule covering it. There are no rules by default.

**Every request from the add-in to Claude needs an extra header.** Set it in **Request headers (Claude for Microsoft 365)**, which is empty by default. The headers reach each member's add-in and are hidden after saving.

**Claude cannot install a package from a shell command in Cowork.** Check **Allowed network hosts**, the list of hostnames that tools may reach in Claude Desktop and Claude Code, which defaults to **None listed**. It governs:

* web fetch and shell commands in Chat and Cowork
* inline visualizations
* sandboxed shell commands of Code sessions on macOS and Linux
* the Claude Code command-line tool's sandboxed shell commands, while **Shell command sandbox** is **On**

**A connector or web search is not working.** Adding hosts to **Allowed network hosts** is not the fix, because web search, connectors, and the app's own connections do not use that list.

All three settings are under **Sessions and access** on the **Config** page of the admin portal.